**C# dev here. What's `efs`, and why do my property names look different from the Claude API's JSON?**

`efs` stands for Enterprise Frontier Safeguards, one of the Anthropic programs that can apply to a user profile, the record that identifies one end customer's traffic. Retrieve the user profile and read `programs`, which has one key per program, such as `cyber` or `efs`. The C# and Go SDKs capitalize these names, so you read `Programs`, `Cyber` and `Efs`. Every user profile has every key, so look at the value. It's either `null`, meaning Anthropic has no status to report, or an object whose `status` is `active` when the program applies, otherwise `pending` or `rejected`.